**Q: I'm new to agents, so bear with me. In Anthropic's Autonomous Coding Agent Demo, what actually happens once the first session is over?**

From session 2 onward, the Coding Agent runs. It is the second half of the two-agent pattern used by this demo in the claude-quickstarts repository. The first half, the Initializer Agent, runs in session 1 and creates `feature_list.json`, a file of 200 test cases.

In each later session, the Coding Agent picks up where the previous session left off. It implements features one by one, and it marks them as passing in `feature_list.json`. The same agent role handles session 2, session 3 and every session after that, so the application is built up across multiple sessions.